**Q: I'm new to this. To pick the cheapest Claude model for my agent, can't I just compare the per-token prices and take the lowest?**

That comparison can mislead you, because per-token price on the Claude API isn't per-task cost. What you pay for a finished task depends on the token price and also on how many tokens and turns the model needs to get there. A more capable model that finishes in fewer turns can be cheaper end to end, even with a higher token price. The same goes for a newer model.

Measure dollars per completed task instead. Run your own eval on each candidate model and record the pass rate, the number of requests and the cost per task, then choose the cheapest option that still clears your quality bar.